Two people at a pet food company want different reports. The finance director wants every channel side by side. The search specialist wants to dig into individual keywords on one platform.

The Adspirer Marketing Analytics plugin for Claude has a separate reporting skill for each need. For the director, `adspirer-analytics-cross-channel` builds blended cross-platform ad reports: spend, clicks, conversions, CPA (cost per acquisition), ROAS (return on ad spend) and trends by channel across Google, Meta, TikTok, LinkedIn, Amazon, Microsoft, ChatGPT and Walmart Ads. For the specialist, `adspirer-analytics-platform-reports` reports one ad platform in depth. Adspirer's listing says it works at campaign, ad group, ad, keyword, search-term, audience or product level, for any one of the same eight platforms, with Microsoft noted as Bing. The first skill gives breadth across channels and the second gives detail within one.